**Q: While debugging I saw that the very first call of a session has no cache marker on the messages. Bug?**

It is intended. The anthropics/commerce-agents reference agents skip the rolling cache marker, the breakpoint on the newest persisted message, on a session's first call, when there is no assistant message yet. The `commerce-prompt-caching` skill gives two reasons. A one-shot session would pay for the cache write without ever getting a read, and in a longer session the second call's marker covers those first messages anyway.

The logic lives in `build_request_messages` and the loops' `rolling_breakpoint=` argument. If you want the marker off entirely while debugging, the `rolling_conversation_cache` setting turns it off.